**The lambda in a Java `BetaRunnableTool` can use application objects**

A `BetaRunnableTool` in the Claude Java SDK's tool runner (beta) pairs an input class with a function that executes when Claude calls the tool. Since that function is a lambda, it can use objects your application already has. Here it calls a `WeatherService` instance, a stand-in for an application class. `GetWeather` is an input class with public `location` and `unit` string fields.

```java
static class WeatherService {
    String currentWeather(String location, String unit) {
        return "{\"temperature\": \"20°C\", \"condition\": \"Sunny\"}";
    }
}

void main() {
    WeatherService weatherService = new WeatherService();

    BetaRunnableTool getWeather = BetaRunnableTool.of(
        GetWeather.class,
        input -> BetaToolResultBlockParam.Content.ofString(
            weatherService.currentWeather(input.location, input.unit)));
}
```